`managedMcpServers` is the Claude Code setting (v2.1.259 or later) through which an organization provides remote MCP servers. If server-managed settings deliver it, a machine's first launch has no cached copy, so a session can begin before the settings arrive. An interactive session connects the provided servers as soon as the settings come in. A non-interactive `claude -p` run that has already started can finish without them. Gateway sign-in avoids this gap by loading the policy first.